Sasha, a Slack Org Admin at a retail chain on Enterprise Grid, is signed in to the Slack organization admin dashboard and can't find any way to install Claude for every workspace at once.

The starting point is the problem. Setting up Claude Tag, which runs `@Claude` in Slack, begins on a Grid with an organization-wide install of the Claude app, and Slack offers **Install to entire organization** only when the admin starts from inside a workspace. As a Slack Org Owner or Org Admin, Sasha signs in to one of the Grid's workspaces rather than the dashboard. Then, on the Claude for Slack listing (https://claude.com/claude-for-slack), Sasha selects **Add to Slack > Install to entire organization**. The dashboard comes afterward, for adding the app to each workspace where people will use Claude.